For a programming workshop, an instructor wants Claude Code to run without one particular helper agent, and he wants students' live sessions limited to a smaller set of the built-in abilities.

Claude Code 2.1.0 added a way to disable specific agents with this syntax, where `AgentName` stands for the agent's name:

```
Task(AgentName)
```

He can use it in the permissions of settings.json or with the `--disallowedTools` CLI flag. For the second goal, the same release added support for the `--tools` flag in interactive mode, which restricts which built-in tools Claude can use during interactive sessions. So `Task(AgentName)` switches off a named agent, and `--tools` narrows the built-in tools available when a student starts an interactive session.